**Case study: preparing a Kubernetes deployment of self-hosted Claude Managed Agents for 0.17.0**

After upgrading from 0.17.0, Priya's team removed one group's role, replaced a credential, turned on the egress gateway, gave the server a memory limit and raised `limits.max_model_request_bytes`. Then they hit a problem they couldn't fix and decided to go back.

Priya starts from the old files, because a 0.17.0 server can't start with a setting from a later release. She copies the new values files somewhere safe, knowing a repeated upgrade overwrites them. The old server values file and every old sandbox values file go into the top directory of the 0.17.0 archive.

Those old files predate the team's changes and could hand access back, so she edits them:

| Edit | Reason |
| --- | --- |
| Replace `auth.issuers` with its current value | Otherwise one person might pass as another |
| Remove the group's role | The new files no longer allow it |
| Update the replaced credential | It changed after the upgrade |
| Turn on the egress gateway | Otherwise sandboxes regain their earlier network access |

Limits come next, since a session that has outgrown the old release's limits ends permanently at its next turn. She sets the current memory limit in `server.resources.limits.memory` and copies the raised `limits.max_model_request_bytes` value. A raised `limits.max_event_read_bytes` would be copied too. Had the target been 0.16.x or earlier, she would skip both `limits` settings, because those releases don't start with either.

Her plan also covers clients: 0.17.0 and earlier can refuse the `self-hosted-2026-12-01` beta, so it gets removed while the clients are stopped. The changes outside the files that 0.18.0 and earlier can need apply to 0.17.0 as well.